How should a request to Claude look on the wire? The question comes from an engineer adding a chat helper to a model-railway control panel, where he composes HTTP calls by hand and wants a reference call to copy from.

The Messages API, which gives direct access to Claude models, has its endpoint at `https://api.anthropic.com/v1/messages`. Alongside the authorization header, a cURL request sends `anthropic-version: 2026-10-21` and `content-type: application/json`. The JSON body goes through `-d` and carries `model`, `max_tokens` and a `messages` array whose objects each have a `role` and a `content`.

```bash
curl https://api.anthropic.com/v1/messages \
  -H "Authorization: Bearer $(ant auth print-credentials --access-token)" \
  -H "anthropic-version: 2026-10-21" \
  -H "content-type: application/json" \
  -d '{
    "model": "claude-opus-5-6",
    "max_tokens": 1024,
    "messages": [{"role": "user", "content": "Explain what a reversing loop is."}]
  }'
```

Here `claude-opus-5-6` selects Claude Opus 5.6, and the bearer token comes from Anthropic's `ant` command-line tool.